An executive assistant has weeks of saved conversations in Claude for Outlook, which her company connects through a third-party platform. A message reads "Authentication failed. Please sign out and sign back in," and she is about to follow it.

She should hold off. Logging out of the Claude for M365 add-in deletes saved Outlook conversations, and it doesn't fix a 401 error while the connection details and the sign-in stay the same. The checks come first, even if the error says to sign out. On an LLM gateway, she confirms the token with IT. On a direct-cloud connection, IT verifies that her Microsoft Entra ID account is in the assigned group, that it's assigned to the enterprise application if assignment is required, and that the OIDC trust or OAuth client is configured correctly.